**Q: We haven't hooked up any tools yet. Is Claude in Slack pointless until we do? And once we do, does it just write longer replies?**

No on both counts. Claude Tag, meaning Claude added to your team's Slack workspace as a member, can already do useful work wherever it has been added, even with no tools connected. In a channel, for instance, Claude has read what was posted before it answers, so you can ask about recent work right away. Tools extend it past replying in the thread: Claude can take action directly in your team's tools and in your own tools as well.